File frames let an Inference hooks AI security server rule on uploads. Anthropic sends one when a member uploads a file covered by a file check, ahead of both storage and delivery to Claude, and a single verdict settles that upload. Endpoint, headers, and signature are those used for prompt and tool call frames. Inference hooks are limited to Claude Enterprise organizations, file checks are in beta, and only organizations that have **Check files** on get these frames. **Test connection** never produces one.